An attorney supporting a hospitality group's purchasing team has to tell her boss about an indemnity term a vendor won't drop. She wants to hand over choices and not just a problem. The request drafted by the escalation-flagger skill, in the commercial-legal plugin of Anthropic's claude-for-legal repository, lays out three options, each with a single line of support:

```markdown
1. **Accept** — [one line on why this might be okay]
2. **Push back with:** "[proposed counter-language]" — [one line on likely counterparty reaction]
3. **Walk** — [one line on whether that's realistic given the business context]
```

Pushing back comes with actual proposed wording, and walking away is tested against the business context. A short recommendation follows the list, saying which option and why, though the approver makes the decision.